An NG deamidation motif buried in a helix core poses a different risk from one in an exposed interface loop, so a report should say which case applies. To make that possible, each chemical-liability hit in a binder design is annotated with its position, its DSSP secondary structure, its relative solvent-accessible surface area (freesasa run on the monomer model), and its interface status, defined as any heavy atom within 4–5 Å of the target in the complex model. Claude receives this instruction from the Binder Gauntlet developability reference in Anthropic's anthropics/life-sciences repository.